Whether a Claude Managed Agents agent may spawn session threads is a two-way choice in Anthropic's Terraform provider (public beta), and only one side of the choice has further settings. Turning the ability off uses a block named `disabled`, which contains no fields. Turning it on uses `enabled`, where `inline_agents` and `predefined_agents` can optionally be supplied. Both blocks are optional and sit under `multiagent.multiagent_20261001.subagents` in the `anthropic_beta_agent` resource.

```terraform
multiagent = {
  multiagent_20261001 = {
    subagents = {
      enabled = {
        inline_agents     = { enabled = {} }
        predefined_agents = [{ self = {} }]
      }
    }
  }
}
```